**Where do tool results go when Claude calls my tools from a script?**

*With programmatic tool calling in the Claude API, I figured every result still lands in the conversation for Claude to read. Right?*

No, and that difference is the point of the feature. In programmatic tool calling, Claude writes a script that runs in the code execution container. When the script invokes a tool, the container pauses while the call executes. The result is then handed back to the running code, and it does not enter Claude's context. From there the script handles the data with normal control flow, as any program would, and can go on to invoke more tools. Claude receives only the script's final output.